**Planning Travel with the Expedia Plugin for Claude**

The Expedia plugin is an entry in the Claude marketplace, the catalog on claude.com where plugins for Claude are listed. Its purpose is trip planning inside Claude, and its listing sums this up in one line: "Plan travel: search flights and hotels with real-time prices and maps." The listing states that the plugin is currently available for travelers in the US.

According to the listing, the plugin supplies real-time prices and availability for two kinds of travel purchase, flights and hotels. Each is presented in its own way. Hotels are searched by destination and dates, and the results can be seen on a map. Flights are presented for comparison, with the options placed side by side.

Planning and booking happen in different places. Searching, viewing the hotel map and comparing flights all take place inside Claude. A traveler who is ready to book then continues to Expedia and books there. Expedia One Key rewards are earned at that stage, with a condition attached: the rewards apply to eligible bookings.

A trip planned this way therefore has two stages. In the first, a traveler in the US works in Claude, looking up hotels for a chosen destination and set of dates and weighing flight options against each other at real-time prices. In the second, the traveler moves to Expedia to book and, if the booking is eligible, earns One Key rewards.